**When I inventory our customer-owned storage through the Admin API, do I get everything in one response, oldest first?**

Neither by default. `GET /v1/organizations/external_storage` returns your organization's Enterprise Frontier Safeguards (EFS, in beta) buckets as External Storage records, Anthropic's entries for those buckets, sorted newest first and 20 to a page.

Raise the page size with `?limit=`, which goes up to 1,000 per page. For further results, take `next_page` from the response and send it back as `?page=`:

```
GET /v1/organizations/external_storage?limit=1000
GET /v1/organizations/external_storage?limit=1000&page=<next_page>
```